**Q: I'm new to this. I wanted to use the Linear connector in a Claude Code session on our company's own runners, but it's not in the list at all. Do I need to install something on the runner?**

First check whether you have connected it in claude.ai. Connectors are the claude.ai integrations such as GitHub, Slack and Linear. In a Claude Code self-hosted session (self-hosted environments are in public beta on Team and Enterprise plans), a connector that you haven't yet connected in claude.ai Settings isn't listed. The fix has two steps:

1. Connect the connector in claude.ai Settings.
2. Start a fresh session, which picks up the newly added connector.